Chunking text, creating embeddings, searching with BM25 lexical search, building a multi-search pipeline, reranking results and contextual retrieval are all lesson topics in Claude Academy's "Claude with Amazon Bedrock" course. They appear alongside one lesson on the full RAG flow and another on implementing it. The module that holds them sits after "Tool use" and is called "Retrieval Augmented Generation", abbreviated RAG.